**Why can't I find the Admin API usage and cost reports in the SDK?**

*I thought everything in Anthropic's Admin API sat under `client.beta.organization`. My old curl script hits the cost report and I want to port it.*

Those two reports are an exception. `GET /v1/organizations/usage_report/messages` and `GET /v1/organizations/cost_report` are legacy endpoints. They remain supported, but they aren't in the SDKs, so you call them with raw HTTP, as your curl script already does.

They are separate from the Usage and Cost Analytics API, which SDKs expose under `client.beta.organization` as `.analytics.usage` and `.analytics.cost`. That API serves both Claude Console and Claude Enterprise organizations. You can keep the script for the legacy reports or look at the analytics API for SDK access. Platform matters too: Claude Platform on AWS doesn't offer the legacy reports.